# Five beliefs about EFS customer-owned S3 buckets that turn out to be wrong

With customer-owned storage, Enterprise Frontier Safeguards (EFS, in beta) has Anthropic write a workspace's Sealed Safety Data to an Amazon S3 bucket that you run. Each belief below sounds reasonable and is false.

**"Successful requests prove the bucket is fine."** When Anthropic can't write to the bucket, requests continue through a grace period of up to 24 hours. Refusals might begin only once that period is over.

**"Anthropic will store the data itself until we fix things."** Anthropic-managed storage never takes over. Writes are retried for a limited time. On Claude Platform, Sealed Safety Data still unrecovered about 72 hours after it was sent is deleted. Claude Platform on AWS can allow less time, so tell your Anthropic account team the moment you see a failure.

**"An email or the status will warn us."** Don't wait for the email, and don't depend on the status alone. Send requests and look for new objects under `slab/` or `safeguards-data/slab/`. One exception applies: if you selected the storage destination within the last few hours and nothing has arrived, the change might not have taken effect.

**"Draining finishes when the data ages out."** **Draining** means that a workspace once used the bucket and none does now. It has no timer. It ends when you delete the storage destination or select the bucket for a workspace again. On Claude Platform on AWS, a destination that a workspace has used can't be deleted, so it keeps showing as **Draining**; plan on keeping the bucket and Anthropic's access.

**"A deleted bucket can be rebuilt under its old name."** If a workspace used the bucket and its storage destination is still listed, don't reuse the name. Set up a new bucket with a new name.